**Did the SDK drop support for sending a token alongside my key?**

*The Claude API migration notes say a client "holds one credential." Was something taken away, or is there a technical reason?*

The reason is the header. SDKs for Claude API version `2026-10-21` send an API key as `Authorization: Bearer <key>`, and in Python, TypeScript, and C# that is the header an authentication token already used. Since the two now share it, a client keeps only one credential.

Earlier releases behaved differently. A Python `anthropic` v1 client, a TypeScript `@anthropic-ai/sdk` v0 client, or a C# `Anthropic` v12 client configured with both a key and a token sent both, each in its own header. Decide which one the client should authenticate with and pass only that.